**How to install the Research Desk workshop app and create its first agent**

The Research Desk is a Claude Managed Agents workshop in Anthropic's anthropics/cwc-workshops repository, in which agents read SEC filings. These steps lead from an empty directory to the first agent.

**1. Gather three prerequisites.** You need an Anthropic API key that has Managed Agents access, which you get from Claude Console → Settings → API keys. You need Node.js 22+, which `node --version` confirms. You also need an email address for the SEC, because EDGAR demands a contact identity on automated requests. Any real address is acceptable.

**2. Clone, install and start the app.**

```bash
git clone https://github.com/anthropics/cwc-workshops.git
cd cwc-workshops/research-desk
npm install
cp .env.example .env.local     # fill in ANTHROPIC_API_KEY and EDGAR_IDENTITY
npm run dev                    # http://localhost:3100
```

Fill in `ANTHROPIC_API_KEY` and `EDGAR_IDENTITY` in `.env.local` before running the last command. The app is then served at http://localhost:3100.

**3. Create the agent.** This step opens Act 1, "Say hello", which is allotted 15 minutes. Go to the Setup tab, check that the credential and the EDGAR identity show as present, and click **Create your agent**. The click produces two resources:

- An **Environment**, which is a managed cloud container template. It comes with `edgartools` preinstalled, and its networking is limited to SEC and package hosts.
- The **head of research**, an Agent that consists at this point only of a system prompt, `prompts/head_hello_system.md`.

**4. Look at the agent in the Console.** Its id matters later, because the workshop keeps upgrading this same agent through the remaining acts instead of making a new one.